At a small app company, two colleagues both want AppTweak inside their AI tools, for different reasons. Daniel, in marketing, wants to ask questions of AppTweak data and look at the answers as he goes. Mei, a developer, is writing software that calls AppTweak's API. They notice that AppTweak has two AI plugins with similar names and aren't sure who needs which.

A component called `apptweak-api-guidance`, included in the AppTweak API plugin in the Claude marketplace, addresses this question. It explains the two AppTweak AI plugins and when each applies. AppTweak API, the plugin that contains the guidance, is for developers building on the AppTweak API. The other, called the AppTweak plugin, is for interactive analysis of AppTweak data. By that split, Mei's work fits AppTweak API, and Daniel's fits the AppTweak plugin.